# Reference: the authorization log of the Claude Tag gateway sample

The sample gateway in anthropics/claude-tag-wif-gateway-sample records each authorization decision as one JSON line on standard error. It uses Python's `logging` module with the logger name `gateway.access`. Accepted requests appear at INFO with the verified subject (the identifier of the calling agent) and the principal it mapped to. Rejections appear at WARNING with a reason. The token itself is never written. A process that already configures logging gets no extra handler from the gateway; the lines pass through the existing handlers, with `gateway.access` set to INFO.

| Reason | Meaning | Recorded with it |
|---|---|---|
| `invalid_token` | The token was missing, malformed or failed verification | No subject, because an unverified token's claims cannot be trusted |
| `verification_unavailable` | The issuer's key set could not be fetched, so the response was 503 | Not specified in the README |
| `unmapped_subject` | No entry matches this agent | Verified subject |
| `organization_not_in_config` | The control subject and `organization_principals` entries name other organizations | Verified subject |
| `service_not_allowed` | Token and mapping passed, then the service check failed | Subject, principal and service |

A `service_not_allowed` line follows the accepted line for the same request, since the earlier stages had already succeeded.

Admins read agent subjects from this log in order to pin them, meaning to add exact-match entries under `principals`. A logged subject should be pinned only if it starts with the organization's Subject prefix, shown in the **Connect a gateway** dialog of Claude Tag admin settings. That rule holds whichever reason was logged: the reason only compares the subject with the config, so it does not replace the prefix check.